**After I finish the Vertex AI sign-in wizard in Claude Code, do I still need to export environment variables in my shell? And what does it ask me for?**

You don't need to export anything yourself. The login wizard for Google Cloud's Agent Platform (formerly Vertex AI) stores its result in the `env` block of your Claude Code user settings file.

Besides having you choose how to authenticate to Google Cloud, the wizard prompts for your GCP project and your region. It then checks which Claude models that project is able to invoke and gives you the chance to pin them. Setting environment variables by hand is the manual setup path, used in place of the wizard for cases such as CI or a scripted enterprise rollout.